A durable journal has to meet two requirements in a production orchestration harness for the Claude API. First, the store survives process restarts. Second, it stays safe when concurrent writers on different machines use it. In the Python orchestration mode example, subagent runs are journaled to a local JSON file, and durable journaling is the upgrade that replaces that file. The journaling pattern itself stays the same; the store behind it is what changes.